**The web precedents behind SEP-2549**

SEP-2549, the Model Context Protocol (MCP) proposal created 2026-04-09, models its time-to-live (TTL) on two established web mechanisms: HTTP caching through `Cache-Control: max-age`, and DNS TTLs. The proposal observes that both have long demonstrated time-based freshness hints to be a simple, well-understood way of reducing unnecessary refetches. It applies the same pattern to MCP results, such as those of `tools/list` and `resources/read`, and lists alignment with web standards among its motivations.